Pre-empting a cease-and-desist sender with a declaratory judgment (DJ) action or a TTAB cancellation is work that Claude is told not to draft; it goes to outside counsel, following the practice profile's IP litigation row. A recommendation to respond firmly is treated differently, since Claude may offer to carry the response context straight into `/ip-legal:cease-desist --send`. These two outcomes are the hand-off rules for receive mode of the `cease-desist` skill, in the IP Counsel plugin `ip-legal` of Anthropic's `anthropics/claude-for-legal` repository.